**Handling Claude API list results one page at a time in Java**

A Java application that wants to decide for itself when the next page of message batches is requested can skip automatic paging. With the Anthropic Java SDK it processes the current page, checks for another, and reassigns the page variable:

```java
BatchListPage page = client.messages().batches().list();
while (true) {
    for (MessageBatch batch : page.items()) {
        System.out.println(batch);
    }
    if (!page.hasNextPage()) break;
    page = page.nextPage();
}
```

This pattern is manual pagination, built from `page.items()`, `page.hasNextPage()` and `page.nextPage()`.